**Q: The prize in the Claude 4 Invite Contest was "the Max plan." What did that actually get you, just more chatting?**

Higher limits were one part of it. As described at the time of the Claude 4 Invite Contest, the Max plan was a paid plan that offered three things:

- Two AI products in one subscription: the Claude app and Claude Code.
- Anthropic's highest individual usage limits.
- Priority access to the most advanced features.

The contest prize was four months of this plan, valued at $400. Winners who already had Max received a $100 off coupon for four months instead, which made Max 5x free and left Max 20x users paying $100 per month.